**The Claude Cookbook's agent SDK tutorial series**

The agent SDK tutorial series in the Claude Cookbook had three notebooks as of September 12, 2025, and it refers to its subject as the Claude Code SDK (the Python package `claude_agent_sdk`). Notebook 00, Research Agent, builds a simple research agent. Notebook 01, Chief of Staff, moves on to multi-agent orchestration. Notebook 02, Observability Agent, adds integration with external systems through the Model Context Protocol (MCP), an open-source standard for AI-tool integrations.